A command-line helper for C programmers should print its answer piece by piece as it is written, and should try another model if the first one declines. Its author works in Python and wonders whether one request can do both.

On the Claude API it can. Server-side fallback, a beta feature, retries a refused request on another model inside the same call, and it works with streaming. The call goes through `client.beta.messages.create` in the Python SDK:

```python
client = anthropic.Anthropic()

stream = client.beta.messages.create(
    model="claude-opus-5-6",
    max_tokens=1024,
    fallbacks="default",
    messages=[
        {
            "role": "user",
            "content": "How do I prevent buffer overflows in C?",
        },
    ],
    betas=["server-side-fallback-2026-07-01"],
    stream=True,
)

for event in stream:
    print(event.type)
```

Here `fallbacks="default"` requests the fallback, the `betas` list carries the beta header, and `stream=True` makes the call return events to iterate over. The model `claude-opus-5-6` is one of those that support the feature.